**Full header list for a raw Python POST of a user message to a Claude Managed Agents session, with tracing linked?**

Four fixed headers, including the `managed-agents-2026-04-01` beta header, plus the trace context that OpenTelemetry injects:

```python
import os
import httpx2
from opentelemetry.trace.propagation.tracecontext import TraceContextTextMapPropagator

headers = {
    "x-api-key": os.environ["ANTHROPIC_API_KEY"],
    "anthropic-version": "2026-10-21",
    "anthropic-beta": "managed-agents-2026-04-01",
    "content-type": "application/json",
}
TraceContextTextMapPropagator().inject(headers)

httpx2.post(
    f"https://api.anthropic.com/v1/sessions/{os.environ['SESSION_ID']}/events",
    headers=headers,
    json={
        "events": [
            {
                "type": "user.message",
                "content": [{"type": "text", "text": "Summarize the open issues"}],
            },
        ],
    },
)
```

`inject(headers)` copies the active span's trace context into the dict, so call it before the POST, while your span is active. The Claude API reads that context from the W3C `traceparent` header and nests its spans under yours, with no Anthropic SDK involved. If the sampled flag is off, the API emits no span for the request and none under it.